**Writing a lint rule for batch ID keys**

*I maintain static checks for a PHP codebase that sends Message Batches through the Claude PHP SDK. Grepping turns up `customID`, `custom_id` and `customId` as the request ID key. Which should the rule allow?*

Allow `customID` and `custom_id`, and flag `customId`. The first two are the working spellings for the key that labels a request in a message batch. The third isn't translated: the SDK sends `customId` exactly as typed, and the request goes out with no `custom_id` at all.

```php
['customID'  => 'req-1', 'params' => [...]]  // works
['custom_id' => 'req-1', 'params' => [...]]  // works
['customId'  => 'req-1', 'params' => [...]]  // sent as written, no custom_id
```

The bad spelling differs from `customID` only in the final letter's case, so make the rule case-sensitive.